A small studio maintains a website-editing assistant that has sat on Claude Opus 4.1 for a long time. It lets Claude modify template files, and its code branches on a fixed list of reasons why a reply ended. The studio is jumping straight to Claude Opus 5.6.

Two steps in the Claude Opus 5.6 migration are specific to Messages API code coming from Claude Opus 4.1. One concerns the text editor tool, which the assistant uses for those file changes: update it if you use an earlier version. The other is to handle the `model_context_window_exceeded` stop reason, a value that arrives in `stop_reason`.

With the Python SDK, the added branch looks like this:

```python
response = client.messages.create(...)

if response.stop_reason == "model_context_window_exceeded":
    # Handle this stop reason
    pass
```

These two come on top of the broader changes from Claude Opus 4.1, such as removing sampling parameters and prefill.